A coordinator at a equipment rental firm keeps customer and booking information in a Microsoft business data store. She wants to ask an AI assistant to look up an entry, fix a wrong one, or add a new one, instead of doing each step by hand.

The claude.com marketplace lists a connector for this, named Microsoft Dataverse. A connector here is the link between an AI assistant such as Claude and another system. The listing describes its purpose this way: "Connect AI assistants to Microsoft Dataverse to query, create, update, delete, and search data in Dataverse."

Her lookups fall under query and search, her corrections under update, and her new bookings under create. Deletion is also among the five listed actions. To get started, she opens the Microsoft Dataverse listing and selects "Add to Claude", which opens in a new tab.